The deck conventions of `pptx-author`, a skill in Anthropic's financial-services repository that writes PowerPoint files in headless managed-agent sessions, mirror those of the live-Office `pitch-deck` skill. Among them is the rule "One idea per slide." Under it, the title of a slide states the takeaway and the body of the slide supports that takeaway.